**Putting a connector request block in place, and lifting it**

*Q: I looked for `connectorRequestBlocks.create` in the Anthropic TypeScript SDK and it isn't there. How do I add a block, and how do I undo one?*

A: The method you want is named `set`, not `create`. Both operations are beta and take the directory connector ID first:

```ts
await client.beta.organization.connectorRequestBlocks.set(directoryConnectorID, { ...params });
await client.beta.organization.connectorRequestBlocks.delete(directoryConnectorID, { ...params });
```

`set` issues POST /v1/organizations/connector_request_blocks/{directory_connector_id} and gives back a `BetaConnectorRequestBlock`. To take the block away, `delete` sends DELETE to that same path, and its result is a `BetaDeletedConnectorRequestBlock`. The resource sits directly under `client.beta.organization`, beside `connectorRequests` and not inside it.